A marketplace allowlist or blocklist in a Claude Team or Enterprise organization doesn't check Anthropic-built marketplaces or uploaded plugins in claude.ai, so each of those needs a separate control. For an Anthropic source, open **Marketplaces** in **Organization settings** and choose **Remove from organization** in its row menu. For member uploads, turn off **User-created skills** or **Members can create plugins** under **Policy**. Turning that setting off also removes the other plugin options from members' **Add** menu.